**What permissions does someone need to upload a review response to an EFS bucket? We'd like to encrypt responses with our team's separate KMS key.**

Skip the separate key: Anthropic cannot read a response encrypted under another KMS key. Responses in an Enterprise Frontier Safeguards (EFS) bucket belong under `review-responses/` and must use the bucket's default encryption.

On top of their read access to review files, the people writing responses need these in their own IAM policies:

- `s3:PutObject` on `review-responses/*`
- `kms:GenerateDataKey` and `kms:Decrypt` on the bucket's key

Anthropic reads your responses through the roles that the CloudFormation stack creates, but none of those roles is able to write, change or delete them.